**Troubleshooting member availability in the SDK browser toolset**

These entries cover the beta browser toolset in the Anthropic Python and TypeScript SDKs. A driver is the class that operates the browser, and members are the actions Claude can call on it. `MyBrowser` stands for your driver class.

**Symptom: a configuration error after enabling a member.** You wrote something like this:

```python
MyBrowser(backend, configs={"read_console": {"enabled": True}, "navigate": {"enabled": False}})
```

The line enables `read_console` and disables `navigate`, and it assumes that the class implements `read_console`. Turning on an unimplemented member through `configs` is a configuration error unless the class overrides `execute`. Implement the member or remove the entry. The same holds for the TypeScript form:

```typescript
new MyBrowser(backend, {
  configs: { read_console: { enabled: true }, navigate: { enabled: false } }
});
```

**Symptom: Claude is offered actions that the driver can't perform.** Look for an `execute` override, perhaps one added for logging. An override makes the SDK treat all members as implemented, which means Claude is offered each member that is on by default, whether or not the driver can serve it. Disable the unserved members with `configs` before you use the driver.

**Symptom: the driver's method never ran for a call Claude made.** Check whether the member is disabled. In the configuration above, `navigate` is off, and the SDK refuses calls to a disabled member ahead of your code. No logging inside the driver's `navigate` method will fire for such a call. If Claude should be able to navigate, stop disabling that member.